Email domain verification in a Claude for Teachers organization takes three actions from the admin. They add the district's email domain, publish the DNS TXT record shown on the page, and click Verify. Seats then open, and the free Claude for Teachers plan applies automatically. The admin needs access to the domain's DNS records to complete this step for a US K-12 school or district.